At a furniture retailer, two engineers disagreed in a pull request about a code comment. Their assembly-instructions chatbot calls Claude through Amazon Bedrock, and the comment claimed that AWS had published an official write-up when Claude Sonnet 4.5 became available there. One engineer wanted a citation; the other could only remember that he had read it somewhere.

The write-up exists. It is a post on the AWS blog titled "Introducing Claude Sonnet 4.5 in Amazon Bedrock", and it introduced the model's availability on Bedrock. The address to paste into the comment is:

https://aws.amazon.com/blogs/aws/introducing-claude-sonnet-4-5-in-amazon-bedrock-anthropics-most-intelligent-model-best-for-coding-and-complex-agents/

Because the post is hosted on AWS's own site, it supplies the AWS citation that the reviewer asked for. It concerns Claude Sonnet 4.5 specifically, so the comment should name that model version.